Developers who reach Claude through Microsoft Foundry (hosted on Anthropic), Claude Models on Google Cloud (Anthropic managed), Claude Platform on AWS or the Claude API directly can all let Claude run commands and edit files in a sandboxed container. On those platforms the Messages API supports this for all models, and the feature that provides it is the code execution tool.